**Inviting members by script starts with your own role**

By default, sensitive Admin API actions in a Claude Console organization, such as inviting a member, accept one credential only: an access token with the `org:admin` scope. A user who wants to script those actions has to sign in with that scope, and the sign-in depends on the user's organization-level role. Of the five roles (`user`, `claude_code_user`, `developer`, `billing` and `admin`), the one that qualifies is `admin`.